**`client.messages.batches.create()` in the Python SDK**

`client.messages.batches.create()` sends a list of requests to the Claude API as one Message Batch. Each list item is a `Request`, imported from `anthropic.types.messages.batch_create_params`, with a `custom_id` and `params`. The `params` value is a `MessageCreateParamsNonStreaming`, imported from `anthropic.types.message_create_params`. Here `tickets` maps each ticket ID to its text:

```python
import anthropic
from anthropic.types.message_create_params import (
    MessageCreateParamsNonStreaming,
)
from anthropic.types.messages.batch_create_params import Request

client = anthropic.Anthropic()

requests = []
for ticket_id, text in tickets.items():
    prompt = f"Summarize this support ticket in one sentence:\n\n{text}"
    requests.append(
        Request(
            custom_id=ticket_id,
            params=MessageCreateParamsNonStreaming(
                model="claude-opus-5-5",
                max_tokens=4096,
                messages=[{"role": "user", "content": prompt}],
            ),
        )
    )

batch = client.messages.batches.create(requests=requests)
```